# Decision guide: token tool or framed sign-in form for a site embedded in an MCP App

A website that an MCP App in Claude loads in an `<iframe>` inside its view, the app's rendered UI, has two ways to sign a user in. The deciding question is whether your sign-in pages can be framed.

**If they can be framed**, you can show a sign-in form inside the frame. No token passes through a tool.

**Otherwise**, use a token. Your server offers a tool that returns a short-lived, single-use token, with `_meta.ui.visibility` set to `["app"]`. The view calls it through `app.callServerTool()` and forwards the token with `postMessage` to the site's exact origin. The site accepts the message only when `event.origin` is `https://` plus the connector's sandbox host, which serves the view. Your server issues a session only when the exchange request's `Origin` header is the site's own origin.

The token route carries a risk. The `["app"]` value tells clients not to offer the tool to the model, but don't count on it for secrecy in any client. The model may still be allowed to call the tool, and a token that enters the conversation can be exchanged by anyone who obtains it, until it expires.

**With either choice**, protect the signed-in user's data with all four server measures:

* Send a `frame-ancestors` directive that restricts which pages can frame the site.
* Accept session-cookie requests that change data or open a WebSocket only when `Origin` is your site's own origin.
* Refuse session-cookie requests with `Sec-Fetch-Site` of `cross-site`, unless `Sec-Fetch-Mode` is `navigate` or `Origin` is your site's own origin.
* Add `Cache-Control: no-store` to each response that holds the user's data, scripts and style sheets included.